# Four assumptions about Claude defaults that measurements contradict

**"Leaving out the thinking setting turns thinking off."** On Claude Sonnet 5, an omitted setting hands the choice to the model's default. In Anthropic's August 2026 test of final-answer formats on an issue-triage job, no request carried a thinking setting, yet roughly half of the responses contained thinking. Those thinking tokens were counted as output tokens.

**"With no setting, two models think equally often."** Claude Managed Agents keeps its own thinking settings for each model and uses them when the caller sends none. Across Anthropic's 79 scripted agent tasks, that produced thinking in 59% of Claude Haiku 5.5's requests (with effort set to `medium`) and in 22% of Claude Haiku 4.5's.

**"The caching factor compares a cached run with an uncached one."** Claude Managed Agents applies prompt caching itself, so Anthropic priced the same recorded Claude Haiku 5.5 requests in two ways. The numerator bills every input token at the input price and leaves output tokens unchanged. The denominator prices each session separately, treating each request's prior prompt as a cache read and its new tokens as a 5-minute cache write. The ratio was 1.7 for the October 7, 2026 run and 1.7 again for a second run on October 8.

**"A 90% price cut means a 90% smaller bill."** Token prices dropped by up to 90% between Claude Haiku 4.5 and Claude Haiku 5.5, but the token cost of those 79 tasks dropped about 75%. The shortfall came from a small share of Claude Haiku 5.5 requests whose prompts exceeded 100,000 tokens and paid higher prices. Both cost figures use list prices with 5-minute prompt caching and leave out session runtime.